**Q: Which fields on the init message can I count on, and which need a guard? TypeScript Agent SDK.**

The init message in the TypeScript Agent SDK has the type `SDKSystemMessage`, and it declares fifteen required fields: `type`, `subtype`, `uuid`, `session_id`, `apiKeySource`, `claude_code_version`, `cwd`, `tools`, `mcp_servers`, `model`, `permissionMode`, `slash_commands`, `output_style`, `skills` and `plugins`. The last of these is an array of `{ name, path }` objects.

Eight fields are optional and may be missing: `agents`, `betas`, `terminal_slash_commands`, `plugin_errors`, `fast_mode_state`, `fast_mode_disabled_reason`, `effort` and `capabilities`. Guard those before you use them:

```typescript
if (message.type === "system" && message.subtype === "init") {
  console.log(message.tools);        // required
  console.log(message.agents ?? []); // optional
}
```